**Q: Was adding Claude a top-down call at Clay that locked every customer into one model?**

Neither part is right. Clay, the sales outreach platform for RevOps and growth teams, lets each user choose a preferred AI model, and the push to add Claude models came from its user community of AI enthusiasts. Anthropic's case study on Clay calls the demand for Claude overwhelming and quotes two employees on it. Software Engineer Adam Eldefrawy said, "Users were begging us to implement Claude." Yash Tekriwal, Head of Education, added, "Hundreds of customers asked us when we were going to add the models."